Video scripts differ in tone and purpose. A decisive, experience-based look at strengths and weaknesses falls under Reviews, while authentic, intimate, conversational material is a Personal vlog. Sharp, unexpected observations with clever timing belong to Comedy, and immersive writing with vivid details and emotional connection is Storytelling. Clear explanations with relatable examples are Educational, and high-energy, culturally relevant content in trendy language is Entertainment. These six genres form an example category set for a routing workflow, in which a Claude API application classifies each topic and picks a matching prompt.